No actual model training is involved when a developer readies a Claude persona for varied situations using a prompt. The developer thinks through what commonly comes up, for example a question about best practices or a document that is hard to interpret, and writes the reply the character should give in each case. Reading those pairs in the prompt equips Claude to stay in character across diverse situations. This list of common scenarios and expected responses is Anthropic's technique of preparing Claude for possible scenarios, called "training" only as a figure of speech.